An infrastructure engineer is writing an on-call bot in Go that lets Claude restart services, with a person confirming each restart. A TypeScript colleague suggests denying calls from the loop by inserting your own messages, and the engineer finds `AppendMessages` and assumes it does the same job.

It doesn't. The tool runner in the Claude API's Go SDK, the beta helper that calls the API, runs tools and returns results to Claude, has no take-over from the loop. `AppendMessages` neither takes over the turn nor stops the function, so the restart would go ahead.

To stay on the runner in Go, put the approval gate in the tool's handler. The handler asks for confirmation and, on refusal, returns a "user declined" result instead of restarting anything. The other option is a manual loop, which is the recommended choice for human-in-the-loop approval.